Position 20 cannot be honored in a file of 12 lines, and neither can a negative position. For the Claude API memory tool, an application that receives such a request from Claude should report the allowed bounds, which run from zero to the file's line count. The recommended error for this example is:

```text
Error: Invalid `insert_line` parameter: 20. It should be within the range of lines of the file: [0, 12]
```

The value 12 itself is accepted and adds text after the last line. This check applies to the `insert_line` field of the `insert` command.